Exception handlers around Claude API client setup in Python may need a new type after the move to `anthropic` v2. Version 1 signaled `TypeError` only when two of `credentials`, `config` and `profile` were combined. Version 2 adds `api_key` and `auth_token` to that set, permits at most one non-`None` value per constructor, `copy()` or `with_options()` call, and raises `ValueError` otherwise. `AnthropicAWS` is an exception, like other platform clients with their own rules: given a key and a token, it raises nothing and sends the key.

```python
Anthropic(api_key=key, auth_token=token)  # ValueError
Anthropic(api_key=key, auth_token=None)   # None doesn't count
```